**When the user types an answer of their own (Claude Agent SDK)**

A user facing "Summary" and "Detailed" as choices might want neither and write something else, provided that the application supports free-text input. In the Claude Agent SDK, whatever the user typed takes the place where an option's `label` would go, under the question text as key. A TypeScript example:

```typescript
answers: {
  "How should I format the output?": "One table with short notes"
}
```

The custom text thus becomes the value in the `answers` object returned for the `AskUserQuestion` call.